**Decision Guide: Which Claude Creative Connector Fits the Task**

Claude's creative-tool connectors, announced in Anthropic's Claude changelog, link Claude to outside creative applications. Because what a connector does varies with the application behind it, the choice starts from the work at hand. The questions below cover four of the connectors.

*Is the goal to build or change a 3D model by talking it through?*
Choose the Autodesk Fusion connector. It lets you create 3D models and modify them in conversation with Claude. One condition applies: you need a Fusion subscription.

*Is the work happening in Blender, and does it involve scripting or looking things up?*
Choose the Blender connector. It gives you plain-language access to Blender's Python API and its documentation, and it comes from Blender's own developers.

*Does the project run through Photoshop, Premiere, or Express?*
Choose Adobe for creativity. Those three are among the Creative Cloud apps it covers, and the connector supplies more than 50 tools across Creative Cloud.

*Are you looking for samples?*
Choose the Splice connector. With it you can search Splice's catalog of royalty-free samples and stay inside Claude while you do.

Fusion and Blender make a useful contrast when deciding. The Fusion connector is described in terms of creating and modifying models directly in a conversation, while the Blender connector is described as a way into an API and its documentation.